**Q: I timed a few dozen tasks against the Claude API and my p99 improved after a change. Can I report that to my team as a solid result?**

Treat it as a hint only. The p99 describes the slowest 1 in 100 requests, and measuring it reliably needs many tasks. A few dozen tasks are too few to pin down that part of the distribution.

The `/claude-api latency-optimize` workflow still lets you choose p99 as your focus. When the available data doesn't fit that choice, it uses your choice and states plainly what can and can't be shown, including that a p99 from a few dozen tasks is only a hint. When a difference falls inside the noise, the workflow reports "can't tell".